Creating a room, adding or adjusting a line item, applying Quick Estimates and surfacing pricing details are estimating tasks that Claude can carry out within the workflows of Verisk's XactRestore. The Claude marketplace listing that describes these abilities says they come "while keeping contractors in control of every change." That listing belongs to the Verisk XactRestore plugin, which serves restoration and remodeling professionals.